Before wiring Claude into a podcast show-notes generator, a developer wants to try prompts from the shell and receive the response as it is produced. Writing a throwaway script for each experiment feels like too much setup.

The `ant` command-line tool sends Claude Messages API requests, and its `--stream` flag on `ant messages create` streams the response incrementally:

```bash
ant messages create --stream \
  --model claude-opus-5-6 \
  --max-tokens 1024 \
  --message '{role: user, content: "Hello"}'
```

The `--model` flag selects Claude Opus 5.6 by its ID, `--max-tokens` sets the output limit at 1024 tokens, and `--message` supplies the user turn. To test a show-notes prompt, the developer replaces `"Hello"` with the prompt text and keeps the other flags as they are.